**Two kinds of "no" in connector sign-up: same handling?**

*A person can refuse on our permission screen, or our Claude sign-in can come back as `access_denied`. I route both through one branch. Is that fine?*

They need separate branches. Your permission screen is where the person allows a client such as Claude to access their account. A decline there ends things directly: redirect to the `redirect_uri` from Claude's request with `error=access_denied` and Claude's `state`.

An `access_denied` returned by your sign-in request to `auth.claude.com` has an extra step. Keep Claude's request and show your login page with a way to cancel. The `error=access_denied` redirect happens only if the person cancels there. Signing in with Claude is a beta service, so details can change.